**Reading MCP tool events from an agent with several servers**

An application that follows a session's event stream in Claude Managed Agents (beta) may see tool events from more than one Model Context Protocol (MCP) server. Each MCP tool event carries a server label that tells them apart. The developer picks that label while creating the agent: it is the `name` field of the server's entry in `mcp_servers`, the same string that the toolset uses as `mcp_server_name`.